**Q: I'm new to Claude. What are my options for making it fit the way I work, so I'm not explaining myself from scratch every time?**

Claude offers three personalization features, and each has its own purpose in helping Claude understand and meet your needs. Instructions for Claude are account-wide, so they reach every conversation you have. Project instructions are narrower and cover only the chats inside one project. Skills add specific behaviors or capabilities to your conversations, such as a way of communicating or specialized expertise. General preferences belong in Instructions for Claude, context for one body of work belongs in project instructions, and customization of how responses are formatted and delivered is the job of skills.